`permissions.deny` and `permissions.allow` are the two rule lists in this Claude Code managed settings example. Managed settings are settings that a platform team deploys through MDM or the admin console. The deny list below stops Claude's file tools, and by default shell commands running in the sandbox, from reading the project's `.env` files and its `./secrets` folder. It also blocks the WebFetch tool and the usual `curl` and `wget` commands. Commands that match the allow list run without a prompt.

```json
{
  "permissions": {
    "deny": [
      "Read(.env*)", "Read(./secrets/**)",
      "WebFetch", "Bash(curl *)", "Bash(wget *)"
    ],
    "allow": ["Bash(git *)", "Bash(make test)"]
  }
}
```